Nobody at the car-rental chat service touched a certain security sign-off, yet a stored record says that it ended. A teammate guesses that it expired and suggests a calendar reminder for next time.

A reminder would miss the cause. In Security posture, a `lapsed` activity means that the security control's check result or its current value differs from the one the attestation (the sign-off) was saved on. It does not mean that an end date (`review_date`) passed.

To catch these automatic endings, add a rule to the security information and event management (SIEM) system that stores Compliance API Activity Feed activities:

```sql
type == "org_security_control_attestation_updated"
AND action == "lapsed"
```

Treat each match as a prompt to review the control that the activity names. A `lapsed` activity can come late, so run the rule over the time since its last completed run, by when you stored the activity.